A DevOps contractor supports several clients and keeps forgetting the longer skill names when he is in a hurry. In the middle of a page, he wants something short to type to Claude.

The Rootly plugin for Claude provides slash commands that act as aliases, meaning alternative names, for its skills:

```
/action     alias for retrospective
/alert      alias for alert-triage
/announce   alias for incident-communications
/brief      alias for incident-communications
/cover      alias for on-call
```

When a Rootly alert arrives, `/alert` takes him to alert-triage, which assesses it. For a status update or stakeholder brief, either `/announce` or `/brief` works, because both point to incident-communications. A question about who can take a shift goes through `/cover` to the on-call skill, and `/action` leads to retrospective, the skill for post-incident reviews and action-item reviews.